**Recipe: carrying a user profile ID through an older Amazon Bedrock SDK in Go, Rust, or PHP**

Claude on Amazon Bedrock (`bedrock-runtime`) attributes a request to an end customer when the request body has a top-level `user_profile_id` field. The latest SDK client places it there. An earlier version leaves the request unattributed unless you add the field, and you might be on one if you installed the SDK with the commands from the install instructions for accessing Bedrock.

**Step 1. Find your language's option for adding a body field.**

- Go: `option.WithJSONSet()`
- Rust: `.extra_field()`
- PHP: `extraBodyParams`
- Java: `.putAdditionalBodyProperty()`
- Ruby: `request_options: {extra_body: {...}}`
- Python: `extra_body`

**Step 2. Add the one field.** In Python, the added argument looks like this:

```python
extra_body={"user_profile_id": "uprof_011CZkZCu8hGbp5mYRQgUmz9"}
```

**Step 3. Change nothing else in the body.** The SDK builds the URL from the body's `model` and, for a streaming call, from `stream: true`, so those stay as they were.

**Step 4. Treat TypeScript and C# differently.** Teammates porting this recipe to those languages use `body` in TypeScript and `MessageCreateParams.FromRawUnchecked()` in C#. Each of these replaces the entire body rather than adding to it. The value you pass therefore needs every field of the request together with `user_profile_id`, including the original `model` and `stream: true` when streaming.

Two kinds of work should go out without the ID: batch inference jobs, and requests for Claude Opus 4.1, which can fail with a `400` when they carry it.